# The Storage window in Claude Desktop on 3P

Claude Desktop on third-party (3P) keeps conversations on the user's device, so they take up local disk space. The **Storage** window, which requires Claude Desktop 3.6556.1 or later, shows how much space Claude uses on the device. A user opens it by going to **Settings > Desktop app** and clicking **Manage** next to **Storage**, or by entering `/storage` in the message box in the Claude or Code tab.

The app also points users to the window. When less than 10 GB is free on the disk that holds the application-data directory, a **Low disk space** notice appears, and its **Manage storage** button opens **Storage**. No configuration key lets an administrator hide the window or the notice.

Cleanup in the window applies to space that the user's own sessions use on the device. Pinned sessions are excluded. Whatever the window deletes is gone, because users can't undo these deletions.

For chats and tasks, the window deletes the inactive ones. That includes runs of scheduled tasks, and it includes inactive chats and tasks that belong to a project still in use. With them go the same files, live artifacts, designs and slide decks that automatic deletion, the retention-based removal of idle sessions, deletes with a chat or task. Other files stay, such as a task's live artifacts, designs and slide decks, the rest of `~/Claude/`, and files in folders that the user connected.